**Q: Clicking a variant row in the Summary tab of my hill-climbing report opens a diff whose paths all start with `.claude/hillclimb/`. Is that expected?**

It means the patch was cut against the wrong files. The full report viewer's diff drawer renders `vN/change.patch`, the diff saved for each round of hill-climbing a Claude-powered app on an eval, so whatever paths are in the patch are the ones you see.

Cut it against your real source paths, not a scratch copy under `.claude/hillclimb/`. Each hunk should read as an edit you can apply directly to your repo. Having the loop iterate on a temporary copy is no exception: in that case, diff the original file instead.